**`anthropic-version` and `anthropic-beta` headers for Get Cost By Dimension**

The headers `anthropic-version` and `anthropic-beta` accompany the example requests to Get Cost By Dimension (`GET /v1/organizations/analytics/cost`), the beta endpoint that returns cost in USD broken out by dimension. Their values are:

```
anthropic-version: 2026-10-21
anthropic-beta: analytics-usage-cost-2026-08-24
```

Both lines are identical in the examples for all three platforms: the Claude API, Claude Platform on AWS, and Google Cloud (Anthropic managed). The request URL differs per platform, as does the credential used to authenticate.